Choosing a credential for Claude compliance work starts with the task. To read a flagged message, use an access token, not a key. To call a Safety Case endpoint, use one of the Compliance Access Keys or Console Admin API keys that those endpoints accept, since only some qualify. For anything other than these two tasks and the Activity Feed, a Compliance Access Key with the relevant scope is required. The rule behind this is that the Compliance API determines reach from credential type and scopes.